**Q: I've worked through a fair number of notebooks and I mostly care about the eval side. My understanding is that the evaluation scripts for the Claude classification cookbook are built on Promptfoo. Is that correct, and where are the instructions?**

That is correct. The evaluation scripts for the "Classification with Claude" guide in Anthropic's claude-cookbooks GitHub repository use Promptfoo. They are stored in the `evaluation/` directory of the guide's folder, `capabilities/classification/`, alongside the main tutorial notebook `guide.ipynb` and the `data/` directory of files for examples and testing.

For evaluation instructions, the guide's README points to a separate file, `evaluation/README.md`. From the root of the repository, that path is `capabilities/classification/evaluation/README.md`.